**Does `clear_at_least` mean "clear as much as you can, up to this amount"?**

No, it is a floor, and an unmet floor cancels the edit. On the Claude API's tool result clearing strategy (`clear_tool_uses_20250919`, part of the context editing beta, header `context-management-2025-06-27`), `clear_at_least` sets the minimum number of tokens to remove each time the strategy activates. When the API can't reach that amount, it doesn't apply the strategy.

```json
{
  "type": "clear_tool_uses_20250919",
  "clear_at_least": {"type": "input_tokens", "value": 5000}
}
```

The option exists because of prompt caching. Clearing tool results invalidates cached prompt prefixes and brings cache write costs, so a tiny saving may not be worth the break. No minimum applies unless you set one.